**Questions and answers about configuring regulatory-legal**

*What is the plugin for?*
The Regulatory Counsel Plugin (regulatory-legal), part of Anthropic's claude-for-legal GitHub repository, monitors regulatory feeds, diffs new regulations against a team's policy library and brings gaps to the surface. It is wired for CourtListener, the Federal Register API and direct regulator feeds.

*How does it avoid alerting on everything?*
It learns a materiality threshold, the user's own sense of which changes are significant. With that threshold, it doesn't alert on every commissioner's speech.

*Where does the threshold come from?*
It is learned on the first run, `/regulatory-legal:cold-start-interview`. That skill asks which regulators the user watches, connects the folder of policy documents and learns what "material" means to the user. It then builds a watchlist and indexes the policy library.

*Does setup have to be repeated after a plugin update?*
No. The configuration is stored at `~/.claude/plugins/config/claude-for-legal/regulatory-legal/CLAUDE.md`, and that file survives updates, so setup is needed only once.

*Can the configuration change afterward?*
Yes. The file is also the practice profile, which improves as the plugin is used. Skills point out when an output depended on a default that should be tuned. There are three ways to make a change: run setup again, edit the file directly, or tell a skill to record a new position.

*Does every user need matter workspaces?*
No. The skill `/regulatory-legal:matter-workspace` is limited to multi-client private practice. For those users it manages workspaces with five options: new, list, switch, close and none.